`secret_store.type` selects the secret manager that holds vault credentials for a self-hosted Claude Managed Agents server. Its environment variable is `CMA_SECRET_STORE__TYPE`. The values are `aws_secrets_manager`, `gcp_secret_manager`, `azure_key_vault` and `hashicorp_vault`. The setting has no default, and without it vault credentials stay in the database. Setting it also makes `secret_store.prefix` required.

```yaml
secret_store:
  type: aws_secrets_manager
  prefix: cma/
  region: us-east-1
```